# Why a listed folder allows nothing on an SSH host in Claude Desktop

A folder written as `work`, or as `\work` on Windows, grants no access on an SSH host under the rules that Claude Desktop v3.6556.1 (2026-10-22) introduced. The accepted forms are full paths for that host, such as `~/work` or `C:\work`, containing no `..`. Symbolic links are another cause: one that is listed inside another listed folder gets dropped, and the fix is to name its target folder instead. These checks apply to the managed key `allowedWorkspaceFolders`.